Credentials that Anthropic issued to an agent's environment, and credentials limited to one session, can't be used to send a `user.message` event to a Claude Managed Agents session with async tools. The API rejects such a request with status 403 or 400. Send the message from your application instead. Managed Agents is in beta, with the header `managed-agents-2026-04-01`.